**A repo name in my Claude Tag Bundle changed, and nobody edited the Bundle**

*Yesterday my read returned one name, and today the same slot shows another. I assumed the API echoes back whatever string I saved. Is someone tampering with it?*

A rename on GitHub is enough to explain it. Get Bundle Repositories, part of the beta Claude Tag API for Claude Enterprise organizations, reports each entry under the name that GitHub has when you make the request. It doesn't simply replay the text you sent earlier.

If a repository is renamed, its entry changes on your next read. The same happens when the GitHub organization that owns it is renamed. Code that compares two reads should allow for an entry changing because of a GitHub rename alone.